**What's the separate "resume" call for a Claude Managed Agents session sitting at `budget_reached`?**

The budget update is what resumes it. `budget_reached` marks work that paused at the session's spend cap, and an accepted change to that cap lets the paused work continue:

```bash
curl -X POST https://api.anthropic.com/v1/sessions/$SESSION_ID \
  -H "Content-Type: application/json" \
  -H "x-api-key: $ANTHROPIC_API_KEY" \
  -H "anthropic-version: 2026-10-21" \
  -H "anthropic-beta: managed-agents-2026-04-01" \
  -d '{ "budget": { "type": "limit", "max_list_cost": { "amount": "4000", "currency": "USD" } } }'
```

This sets the limit to $40.00, with the amount given in cents. Choose a number larger than the list cost the session has consumed, because a new cap has to exceed that figure. Managed Agents is a beta feature, hence the `anthropic-beta` header.